After each role change, Amara's onboarding bot at a design agency posts a short confirmation to the team chat. She has been typing the person's name into the message by hand and would rather have the bot fill it in.

The reply from the Claude API's Update User endpoint, `POST /v1/organizations/users/{user_id}`, gives her what she needs. The endpoint returns an `OrganizationUser` object, and the example 200 response looks like this:

```json
{
  "id": "user_01WxYzAbCdEfGhJkMnPqRsTu",
  "added_at": "2024-10-30T23:58:27.427722Z",
  "email": "user@example.com",
  "name": "Jane Doe",
  "role": "admin",
  "type": "user"
}
```

It has six fields: `id`, the `added_at` timestamp, `email`, `name`, `role`, and `type` with the value `"user"`. Amara's bot reads `name` and `role` to compose its message. The sample shows `admin` in the `role` field, but `admin` cannot be assigned through the API.